**Our sessions run in auto mode, which already screens risky actions. Can I skip writing deny rules in Claude Code and let it catch the things that must never happen?**

Don't rely on it for those. Auto mode is a permission mode in which a classifier model judges each action so commands can run without your approval. It does that job well, but it's making judgment calls and some can be wrong.

Its behavior isn't fixed either. You can adjust what it regards as risky, and your organization can switch it off altogether. Put "never" rules in deny rules or hooks instead. A deny rule such as `Read(./.env)` holds in every permission mode, auto included.